The Zoom classic OAuth scope `phone:write:admin` covers call-routing administration in Zoom Phone, according to the classic OAuth scopes reference in the Zoom plugin for Claude (anthropics/knowledge-work-plugins). For auto receptionists it lists Add an auto receptionist, Update an auto receptionist, Update auto receptionist IVR and Delete a non-primary auto receptionist; the delete API names non-primary receptionists specifically. For queues and pickup groups it lists Update call queue details, Delete a call queue, Add a group call pickup object and Delete group call pickup objects.